# Decision guide: where `autoAllowBashIfSandboxed` belongs

On 2026-11-13, Claude Desktop v5.11492.5 made most shell commands in Claude Code's sandbox ask before running. The setting `"autoAllowBashIfSandboxed": true` undoes that change, but the right place for it depends on who you are and where sessions run. In one case it must not be set at all.

**You run Code sessions on your own macOS or Linux computer.** After the update, most sandboxed commands prompt in Manual and Accept edits, Auto mode checks many of them, and a routine can stop at a prompt. Add the key to the `sandbox` block of `~/.claude/settings.json`, creating it if needed.

**You administer a third-party (3P) deployment with sessions on devices.** The sandbox is the default on managed macOS and Linux, so people see the new prompts. The key goes in the `sandbox` block of Claude Code's `managed-settings.json`. If you are creating that file, it also needs `"parentSettingsBehavior": "merge"` at the top level.

**Your third-party deployment uses SSH hosts.** The edit is the same, made in the `managed-settings.json` on the host.

**Your third-party deployment runs every session on a server that is not an SSH host, and none on the device.** Leave the key out. The release altered nothing about shell prompts here, because the server runs its own Claude Code and not the copy that comes with the app. With `autoAllowBashIfSandboxed` in its managed settings, that server refuses to start sessions.